Language migration is one of the use cases in Anthropic's Code Modernization Playbook. The playbook says organizations using agentic coding tools can navigate complex migrations that preserve business logic while gaining modern language benefits. It offers three examples. Banks can migrate transaction processing systems from C to Java, enabling cloud deployment. VB6 applications can become C#/.NET implementations that support web interfaces. Data processing pipelines can move from Perl scripts to Python frameworks that integrate with modern data science tools.